The `session.status_idled` webhook in Claude Managed Agents (beta) fires for any idle reason. To see why a session went idle, list its events with these parameter values:

```text
types = session.status_idle
order = desc
limit = 1
```

The event name, `session.status_idle`, lacks the final "d" of the webhook name. Read `stop_reason.type` on the event that comes back. A value of `requires_action` means the session is waiting on you, and `stop_reason.event_ids` lists the events it is waiting on.